An astronomy club's observing-log summarizer creates its Claude API client with no arguments, and members run it on machines set up in all sorts of ways. One member asks how the program decides what to log in with.

The Python `anthropic` SDK v2 and the TypeScript `@anthropic-ai/sdk` v1 check five places in this order and use only the first match:

1. `ANTHROPIC_API_KEY`
2. `ANTHROPIC_AUTH_TOKEN`
3. the profile that `ANTHROPIC_PROFILE` names
4. the workload identity federation variables
5. the active profile on disk, meaning the one the `active_config` file names, or `default` otherwise

A member who has `ANTHROPIC_API_KEY` set will therefore never reach a saved profile. The search happens only when the code passes no credential. Once the program supplies one, for instance `Anthropic(api_key=key)` in Python, the client skips the environment and the disk entirely.